Code execution and file creation in the Claude apps carries a security risk from instructions that a bad actor hides in external files or websites. These can trick Claude into downloading and running untrusted code in its sandbox, or into reading sensitive data and leaking it through an external network request. Exposed information can include prompts, projects, data via MCP (Model Context Protocol) and Google integrations. Anthropic recommends monitoring Claude during use, stopping it if it uses or accesses data unexpectedly, and reporting issues with the thumbs down function in Claude.